**Q: I'm new to legal tooling. Why would the NDA triage in Anthropic's claude-for-legal commercial-legal plugin care where I'm planning to send the result?**

Sending it to the wrong audience can waive legal privilege. The plugin's nda-review skill includes a destination check that Claude runs before producing output. If you have named a destination, such as a channel, a distribution list, a counterparty or "everyone", Claude is told to ask whether it is inside the privilege circle, meaning the audience that can receive the document without waiving its protection. According to the skill, public channels, company-wide lists, counterparty or opposing counsel, vendors, and clients (for work product) waive that protection. The canonical version of the rule is `## Shared guardrails → Destination check` in the plugin's CLAUDE.md.